**Do I need to enable thinking for Managed Agents?**

*New here. In my Messages API code I pass a `thinking` setting. Do I have to turn it on for Managed Agents too, or can it be off?*

In Managed Agents, adaptive thinking is always on, so there is nothing to enable. That differs from the Messages API, where `thinking: {"type": "disabled"}` turns it off on models that accept the value, and where some models need `{"type": "adaptive"}` before they think.

Always on doesn't mean that Claude reasons at every step. Adaptive thinking means that Claude determines for each request whether to think and for how long, which suits agent work where the need varies from one step to the next.